**Meeting minutes: kickoff for a lesson-planning app on AWS**

Present: Tomas (backend), Wen (infrastructure), Lucia (product).

**1. Route.** Wen pointed out that AWS customers can reach Claude in three ways, each documented separately and each with its own SDK client. Amazon Bedrock through `bedrock-runtime` uses `AnthropicBedrock`, Claude in Amazon Bedrock uses `AnthropicBedrockMantle`, and Claude Platform on AWS uses `AnthropicAWS`. The group chose Claude Platform on AWS.

**2. Client setup.** Tomas will take the `AnthropicAWS` example for our language from `https://platform.claude.com/docs/en/build-with-claude/claude-platform-on-aws.md`. The same guide explains SigV4 authentication and short-term API keys, and he will report on both. He will also confirm the region and `workspace_id` requirements, and read the credential precedence rules, which determine the credential used when more than one is available.

**3. Permissions.** Lucia will list the API capabilities that the app needs. Wen will then write an IAM policy granting the actions that each one requires, copying action names and resource ARNs from `https://platform.claude.com/docs/en/api/claude-platform-on-aws-iam-actions.md` and starting from its policy examples.

**4. User Profiles.** Nobody knew whether the app needs them. The entry point is `https://platform.claude.com/docs/en/manage-claude/user-profiles.md`, which links to one page per task. Lucia will read `how-user-profiles-work`, which says who needs profiles, and Wen will read `platforms`, which has the rules for each cloud platform. If profiles apply, Tomas will use `attribute-requests` for each SDK's create and attribution code and `manage-profiles` for update and delete code. The remaining page, `check-eligibility`, says which customers are eligible for zero data retention.

**Next meeting:** review of the draft IAM policy against Lucia's list.